Pressing the stop button in a language-learning app's authoring tool interrupts the agent, yet new pronunciation clips keep appearing in the output folder. The agent had started the audio generator as a background process.

That is possible in a cloud environment of Claude Managed Agents with async tools (beta, header `managed-agents-2026-04-01`), where the agent's scripts run shell commands through calls. A process that a call leaves in the background can outlive both the call's timeout and an interrupt. It also doesn't keep the thread `running`, so an idle thread says nothing about whether the generator has finished.

Backgrounding isn't a dependable way to finish long work either. The process can stop when the sandbox gets no calls for a few minutes, even while a script is open. The developer can split the lessons into foreground commands that each fit the roughly 5-minute `bash` limit.